In the Claude for Manufacturing plugin, the `root-cause-capa` skill checks whether a defect has happened before, and it holds that "Absence of recurrence is not evidence of a one-off." Where no prior history exists, the skill says so. Where the plant's quality document library is unavailable, the recurrence check does not run at all, and the result is reported as `no_searchable_history`. That value is never read as meaning that the defect is a first occurrence.